**Q: I lead product for a team of engineers who skim my updates, honestly. Any guidance in Anthropic's stakeholder-update skill on writing for them?**

The skill in Anthropic's Product Management plugin offers four tips for engineering updates. Link to specific tickets, PRs (pull requests) and documents, because engineers want to click through for details. When priorities change, explain why; the skill's reasoning is that engineers are more bought in when they understand the reason. Be explicit about what is blocking the team and about what you are doing to unblock it. Finally, leave out information that does not affect their work, which the skill regards as a waste of their time.